Is a written consent the right vehicle? Are there missing recitals? Do the charter or bylaws permit consent for this action? Those three questions are suggested for a non-lawyer to put to an attorney before a board consent is executed. They sit beside four named ways the consent can fail: it may be invalid, a fiduciary duty may be breached, a signature may be defective, or a conflict may not be properly handled. Both lists appear in the attorney brief of `/written-consent`, a skill in the corporate-legal plugin of Anthropic's claude-for-legal repository.